Two teachers, Hana and Luis, are building a field trip packet with Claude. Hana notices a wrong bus time while Claude is still writing and messages Luis: should they both keep their hands off until it finishes?

There's no need to wait in Claude Docs, Claude's feature for shared documents. Nothing in a doc is locked while Claude works. Hana can click into the doc and type the correct time right away. Her change saves automatically and appears immediately for everyone who has the doc open. Luis can work in the same doc at the same time as Hana and Claude, provided he has edit access, and everyone's edits show up in real time.

For a larger revision, Hana can ask in the conversation, such as "Tighten the intro and add a risks section." Claude edits the doc and tells her what changed.